**Ironclad's MCP server**

Ironclad's MCP server is the component behind the Ironclad Contracts listing in the Claude marketplace. MCP stands for Model Context Protocol, and an MCP server supplies tools that Claude can call. This one lets Claude search two things for a user: the Ironclad contract repository and the user's workflows. Requests are written in plain language. According to Ironclad, the user gets back "the right contracts and answers instantly."